**After raising `maxTokens` a lot, some of our non-streaming Claude calls from Java fail with nothing back. Smaller requests are fine. What's the likely cause?**

A dropped idle connection fits that pattern. Some networks close connections that sit idle for a certain period, and a long non-streaming request can then fail or time out without ever receiving a response from Anthropic. For this reason, avoid a large `maxTokens` value in the Anthropic Java SDK unless you stream.

The SDK periodically pings the Claude API to keep the connection alive, which reduces the impact of such networks, but streaming remains the recommended option for longer-running requests. Keep in mind as well that non-streaming requests time out after 10 minutes by default.